Local reporters use a search tool to ask what a town council said about zoning over several years of meetings. The transcripts total roughly 600k tokens, too much for one Claude Haiku 4.5 request, so the developer wrote code that slices them up, queries each slice, and stitches the answers together.

Claude Haiku 5.5 can take the whole archive in a single request. Its context window, the amount of tokens it can work with at once, is 1M tokens against 200k on Claude Haiku 4.5, and no code change is needed to use it. Two checks come first. Long prompts are billed at higher prices under long context pricing. Also, the newer tokenizer counts the same text as approximately 30 percent more tokens than Claude Haiku 4.5 did, so the transcripts should be recounted; 600k becomes about 780k.